**Issue references in code formatting don't link**

While preparing a release, Aisha asks Claude in Claude Code to draft a commit message. Claude returns it in a code block:

```
Fix crash on empty playlist (soundco/player#214)
```

She tries clicking the issue to confirm it is the right one, and nothing opens, although the reference has the proper owner, repository and number.

The code formatting is the cause. Claude Code's issue reference links skip anything inside a code block or a code span (inline text between backticks). Even a well-formed `owner/repo#123` stays plain text there.

To check the issue with a click, Aisha can ask Claude to mention soundco/player#214 in a normal sentence outside the block. That mention links if her terminal supports hyperlinks and her git remote is on github.com, GitHub Enterprise or gitlab.com.